**Q: Which specific strengths tipped Advolve's decision toward Claude?**

Anthropic's case study lists five things that Advolve's choice centered on after the digital marketing company evaluated multiple AI models:

- Advanced code generation for complex technical implementations
- Consistent reliability with lower hallucination rates
- Superior performance in technical validation tasks
- Comprehensive documentation and implementation support
- Sophisticated multi-platform workflow orchestration

These are given as Advolve's reasons for selecting Claude, and the case study does not say which Claude model version was assessed. It summarizes the decision by saying Advolve chose Claude for its superior capabilities in orchestrating complex systems.